Mei, a backend developer, plans features by chatting with Claude in her browser, then switches to Claude Code to build them. After adding a plugin on the web, she assumes she has to repeat the installation everywhere else she works.

A plugin added from Claude's unified directory (Customize > Plugins, Discover tab, then "Add") is saved to her account. Its skills and commands are available in:

- chat, on the web and in the Chat tab in Claude Desktop
- Cowork
- Claude Code sessions signed in with the same Claude account

The condition in the last item matters. If Mei keeps separate work and personal Claude accounts, she should sign in to Claude Code with the account she used to add the plugin.